`marketplace_validate_deadline_exceeded` is one value of `manifest_error_code` in a plugin marketplace validation report from the Plugins API for Claude Enterprise organizations. It belongs to the codes for which the same request should be tried again later. A retry is not guaranteed to clear it, though: the code can recur when the plugin sources located outside the marketplace are too many or too large.